Whenever a shopper changes stores, a grocery-ordering chatbot on Claude Sonnet 5.6 drops a fresh instruction into the middle of the conversation. These instructions are `system` messages placed inside the `messages` array. The developer wants her own retry code to send declined requests to Claude Sonnet 5.

Claude Sonnet 5 is a permitted fallback model for Claude Sonnet 5.6, but it doesn't support `system` messages in `messages`, and it validates the retry like any request. The retry needs three steps. She builds a copy of the conversation that leaves the `system` messages out. She sends no fallback credit token with it, so this retry redeems no credit. She also keeps the `system` messages in her stored conversation history, which means the filtering applies only to the outgoing Claude Sonnet 5 request and not to the saved record.